Reading every step's instructions up front wastes context and memory, which is why Anthropic's clinical-trial-protocol-skill (anthropics/healthcare on GitHub) directs Claude to open a subskill file only at the moment that step runs. Picking up earlier work is covered separately: when waypoint files from previous steps already exist, the workflow resumes from them automatically. Both points appear in the execution-control instructions at the top of the skill's SKILL.md.